**How `!` commands run in a local Code tab session**

Typing a command after `!` in a local session of Claude Desktop's Code tab runs it in PowerShell on Windows, or in the user's login shell on macOS and Linux. The app makes that choice itself, and Claude then responds to the command's output. Two Claude Code settings that continue to work in the terminal don't change this behavior in the Code tab: `defaultShell` for the shell and `respondToBashCommands` for the response.